On her first morning at a new client, a freelance developer named Noor configured Claude Code for Claude Models on Google Cloud (Anthropic managed), the Claude API that Anthropic runs through a Google Cloud project. Claude Code asked her to log in anyway. Her shell still carried variables from earlier contracts.

A login request, or an `API provider` line in `/status` that lacks `on Google Cloud`, calls for three checks. First, `CLAUDE_CODE_USE_ANTHROPIC_GOOGLE_CLOUD` must be `1`. Second, the installed version must be recent enough:

```bash
claude --version
```

The output should be 2.1.307 or later. Third, Noor removes `CLAUDE_CODE_USE_BEDROCK`, `CLAUDE_CODE_USE_FOUNDRY`, and `CLAUDE_CODE_USE_ANTHROPIC_AWS`. These have to go from her shell and from her settings files, so cleaning only one place is not enough. After changing a variable, she restarts Claude Code and looks at the `API provider` line again.